**Q: Am I right that the merchant agent in anthropics/commerce-agents isn't supposed to draft an edit straight from search results?**

Yes, that is right. The catalog-listings skill, the merchant agent's instructions for listing content in Anthropic's repository, tells Claude to fetch the record with `get_listing` before proposing any edit. Its reason is that the material an edit rests on is in the full record and not in a search row. It names three kinds of material: the attributes, the description, and the review snippets. A search row can point to a listing that needs work, but the proposed title or description is meant to come after the `get_listing` call.